**Why a large prompt can report few input tokens**

A developer sends a very long prompt to the Claude API with caching enabled and sees a surprisingly small input count. That result is typical of prompt caching working well. Content before the last cache breakpoint is reported as cache reads or cache writes, which leaves only the trailing, uncached tokens in the plain count. Anyone reasoning about costs or rate limits should treat that figure as one part of the input. The field holding this post-breakpoint remainder is `input_tokens`.